**An old promise extended to agents**

Some of the team members working beside users are now AI agents, yet the reason people come to the platform, achieving their goals, has not changed. That is how monday.com's team describes its agent-first rebuild: a long-standing self-description as the place where people team up to drive business outcomes now covers a new kind of teammate. In Anthropic's August 20, 2026 article, the team names this lesson "Build on what already works."